Support for Anthropic SDK middleware, the hook that runs your code around SDK requests, is identical on three platforms: the Claude API, Claude Platform on AWS and Claude Models on Google Cloud (Anthropic managed).

| API | Status | Models |
| --- | --- | --- |
| Messages API | Available | All models |
| Managed Agents | Beta | All models |

For Managed Agents, middleware covers your client's calls to that API and excludes the model calls inside the agent's loop.